**Forum thread: "My Claude stream shows the command, then no output"**

**Question.** I send Messages API requests with `"stream": true` and the code execution tool, which runs Bash in Anthropic's sandbox. I can see the command arriving, but my delta handler never prints `stdout`. What am I missing?

**Answer.** Input and output travel differently. A `content_block_start` event first opens a `server_tool_use` block with an `id` and a `name` like `bash_code_execution`. Only the input follows as deltas, in `partial_json` fragments:

```sse
event: content_block_delta
data: {"type": "content_block_delta", "index": 1, "delta": {"type": "input_json_delta", "partial_json": "{\"command\": \"python analyze.py\"}"}}
```

The result has no deltas. It is delivered complete in one `content_block_start` event, whose `content_block` has this shape:

```json
{"type": "bash_code_execution_tool_result", "tool_use_id": "srvtoolu_xyz789", "content": {"type": "bash_code_execution_result", "stdout": "...", "stderr": "", "return_code": 0, "content": []}}
```

Read `stdout` in your start handler, and pair the result with its call by comparing `tool_use_id` to the earlier `id`.

**Follow-up.** That fixed it. There is still a silence between the command and the result.

**Answer.** That silence is expected. Events are sent as they occur, and the stream pauses while the command is executing.

**Follow-up.** In one response the result never came at all. Claude had also called my own `lookup_order` tool.

**Answer.** That case is different. When Claude calls one of your client tools (tools that your application executes) alongside code execution, the API returns the code execution call without its result. Send the `tool_result` blocks for your client tools, and a later response carries the missing result.